Freight quote emails arrive in every format, and a logistics startup parses them with the Claude API. Its developer has three candidate models and three effort settings, and she dreads nine full eval runs.

A staircase walk over model × effort shortens the list. The layout comes first: rows are model tiers ordered by capability, and columns are effort notches from low to high. Each cell is one configuration to score. She enters at the top-left cell, the most capable tier at the lowest effort, and moves monotonically, tracing the boundary between cells that clear her pre-registered quality floor and cells that miss it.

Such a walk visits roughly (tiers + effort notches) cells instead of (tiers × effort notches). For her three-by-three grid, that is about six rather than nine. The cells left unrun are the expensive corner of the grid.